**Build logs are open to the whole engineering team. Does that matter for a pipeline that plans Anthropic resources?** *The job only runs `terraform plan`, never apply, so I figured the logs were dull.*

It matters. With the Anthropic Terraform provider, everything you configure goes into Terraform state as plain text, and plan output displays those same values. Any place that carries the plan shows them as well, including CI logs and pull-request comments.

Two things change that picture. A value marked as sensitive is hidden from plan output, although state still holds it. A write-only argument, such as `token_wo` on `anthropic_beta_vault_credential`, is kept out of both state and plans. For all other values, whoever can read your build logs can read what the plan printed.